# Exercise: plan an upgrade for a cluster behind a gateway

**Scenario.** A company runs self-hosted Claude Managed Agents 0.16.0 on Kubernetes and wants 0.20.0. Model traffic passes through a `bedrock-invoke` model gateway, several agents use fast mode, `egress.mode` is `closed`, and sandbox images are preloaded on the nodes.

**Questions**

1. Which groups of release-specific changes apply?
2. What must happen before the network team modifies its proxy?
3. What happens to the fast mode agents if nothing is changed?
4. Name the conditions that could keep sandboxes from starting.

**Answers**

1. The changes for 0.18.0, 0.17.0, and 0.16.0 all apply, because the lists add up. A cluster on 0.17.0 would need only the first two.
2. The team must follow the upgrade steps for proxies, firewalls, and model gateways before it upgrades or changes a proxy. These steps apply from 0.16.0 or earlier to any deployment with a proxy, a firewall with path rules, or a model gateway. Skipping them can make requests fail and sessions lose files.
3. Unless they meet the fast mode requirements, they run at standard speed and report no error. Such an agent can't be saved, and a session's model can't be overridden with fast mode. The risk covers any model on a `bedrock-invoke` gateway, Amazon Bedrock, or Microsoft Foundry, and it also covers agents that use fast mode with Claude Opus 4.8.
4. With `egress.mode` at `closed` or `gateway`, a route to the internet over IPv6 or to node-level DNS, such as NodeLocal DNSCache, prevents startup. Run the startup checks and close the route. Preloaded images add a second condition, which every sandbox values file must satisfy:

```yaml
image:
  pullPolicy: IfNotPresent
```